**Q: I assumed that since Anthropic designed Claude's `bash` tool, Anthropic also runs the commands. Why is the Claude API handing the call back to me?**

Because `bash` is a client tool, meaning a tool that runs in your application. Defining a schema and executing an operation are separate things. Client tools come in two kinds: user-defined tools, where you write the schema, and tools with Anthropic-defined schemas, such as `bash` and `text_editor`. For the second kind Anthropic specifies the shape of the call, but your application still has to perform the operation.

So what you're seeing is expected. Claude responds with `stop_reason: "tool_use"` and a `tool_use` block, your code runs the command, and you send back a `tool_result`. The tools Anthropic executes are server tools, for example `code_execution`.